Ingrid runs operations for a research lab with several machines that can execute Claude's coding jobs. She has just started a job from the browser and is checking CPU graphs to guess which machine got it.

In a Claude Code self-hosted environment (public beta on Team and Enterprise plans), the logs answer this directly. Each machine runs a runner, the process that executes cloud sessions on the organization's infrastructure. The next available runner picks up the queued session and logs this line, along with its active count and capacity:

```
Picked up session <session-id>
```

The host whose runner printed the line is the one that took the session, so Ingrid can confirm it from the runner's own output. To follow what is happening inside the session, she goes to claude.ai/code, where she watches the session work and reads Claude's replies.